Sui lookups from Claude are covered by a pair of listed tools, one named for balances and one named for objects: `sui_get_balance` and `sui_get_object`. Sui sits alongside EVM (Ethereum Virtual Machine), Solana, Cosmos, Near and Tron as a supported protocol. The plugin that carries both tools is BlockchainQuery, a free offering from the Pocket Network Foundation in the Claude marketplace that needs no API key.